**Q: I'm new to Zoom development and inherited a Mac app that does video. What should I figure out first before blaming the code?**

Start by working out which Zoom product the app is built on. The Video SDK macOS 5-Minute Preflight Runbook, from the partner-built Zoom plugin for Claude, calls this first step "Confirm Integration Surface". You confirm that the app is a Video SDK custom session flow for macOS and not a Meeting SDK app. You then verify that its UI and state are driven by session events instead of meeting semantics.

One more check applies if the app runs on a wrapper platform, where JavaScript (JS) code reaches the native SDK through a bridge. The runbook says such platforms require JS/native bridge synchronization checks.